**How do I avoid forgetting to enroll next month's agents in risk detection?**

*People here spin up agents on our self-hosted Claude Managed Agents server without telling me, and I'd rather not maintain a checklist.*

Turn risk detection on for all agents. Agents that are created later are then reviewed automatically, so coverage doesn't depend on someone remembering each new one. This is a recommended best practice for risk detection, the feature in which Claude reviews agent sessions every day and alerts you to high-risk behavior.

Two things come along with broad coverage. Checks are billed to your organization as calls to Claude Haiku 5.5 through your inference provider, and the content of each reviewed session is sent to that provider.